Does a review pipeline need a real verification step before its prompt can ask for every issue, however uncertain or minor? With Claude Opus 4.8 it does not: a prompt that defers filtering to later verification can be used without that step in place. Building the separation is still often worthwhile, since results often improve once confidence filtering leaves the finding step. Pipelines that already rank, deduplicate, or verify downstream should tell Claude Opus 4.8 outright that the finding stage calls for coverage and not filtering.